**Q: Someone in my staff room said MagicSchool was started by an actual teacher, not just a tech person. True? And what problem was it meant to fix?**

Your colleague is right. MagicSchool's founder, Adeel Khan, is a career teacher. The problem he set out to address is teacher burnout; in Anthropic's case study on the company he says, "Educators experience burnout at higher rates than any other profession." The case study adds that burnout affects the quality of education students receive as well as the teachers themselves. MagicSchool, an AI copilot for K-12 educators and students built with Claude, uses AI to save teachers time on administrative tasks and prep work so they can put their attention on interacting with students.